**Q: I'm the only engineer on our Claude support chatbot. Can I decide what "good" looks like myself, by reading a few transcripts?**

Bring in your support team. The success criteria and detailed evaluations should be written together with them, and they should have measurable benchmarks and goals.

Two groups of metrics are useful. The first judges how well Claude performs its tasks: query comprehension accuracy, response relevance, response accuracy, citation provision relevance, topic adherence, content generation effectiveness and escalation efficiency. The second judges the business impact of using Claude for support: sentiment maintenance, deflection rate, customer satisfaction score and average handle time. Most come with a numeric goal, such as 95 percent or higher for comprehension accuracy.